An invoicing startup has defined its coding assistant in Go with a name, a model and instructions. Now it wants to hand the assistant tools, with one rule covering all of them and separate switches for individual ones.

Claude Managed Agents (beta) offers the agent toolset, a group of tools attached to an agent as a single entry. In the Go SDK, that entry goes in `Tools` on `anthropic.BetaAgentNewParams`, using the union field `OfAgentToolset20260401`. Its two parts match the two needs: `DefaultConfig` carries toolset defaults such as the permission policy, and `Configs` carries per-tool settings.

```go
Tools: []anthropic.BetaAgentNewParamsToolUnion{{
    OfAgentToolset20260401: &anthropic.BetaManagedAgentsAgentToolset20260401Params{
        DefaultConfig: anthropic.BetaManagedAgentsAgentToolsetDefaultConfigParams{
            PermissionPolicy: anthropic.BetaManagedAgentsAgentToolsetDefaultConfigParamsPermissionPolicyUnion{
                OfAuto: &anthropic.BetaManagedAgentsAutoPolicyParam{},
            },
        },
        Configs: []anthropic.BetaManagedAgentsAgentToolConfigParamsUnion{
            {OfWebFetch: &anthropic.BetaManagedAgentsWebFetchToolConfigParams{Enabled: anthropic.Bool(false)}},
            {OfWebSearch: &anthropic.BetaManagedAgentsWebSearchToolConfigParams{Enabled: anthropic.Bool(false)}},
        },
    },
}},
```

The `auto` policy shown here, which lets a call pause for approval, needs Go SDK 1.72.0 or later.